The `build-zoom-virtual-agent` skill in the partner-built Zoom plugin for Claude (anthropics/knowledge-work-plugins) names five high-level scenarios for Zoom Virtual Agent:

- A website campaign launcher with contextual customer attributes.
- Mobile app WebView chat with a native close/handoff bridge.
- External URL handling via a system browser versus in-app browser policy.
- Knowledge-base sync from external systems using a custom API connector.
- A cross-team support flow that escalates from bot to live support with a handoff payload.